**Q: My first plan for Anthropic's Cloud Storage setup shows something under "to change". It's small, so approving is fine, I assume?**

Answer `no`. On the first `terraform apply` of `customer-bucket-setup-gcs.tf`, which creates the Google Cloud bucket for customer-owned storage in Enterprise Frontier Safeguards (beta), only one plan deserves a `yes` at the `Enter a value:` prompt:

```
Plan: 42 to add, 0 to change, 0 to destroy.
```

With any other plan, download the file again from the Claude Console, saving it over the old copy. Then rerun both `terraform init` and `terraform apply`. Should the plan still not match, contact your Anthropic account team.